**Reliable deployment checklist from the Claude Cookbook RAG evaluation**

An evaluation answer in the Claude Cookbook guide "Retrieval augmented generation" (July 2, 2024) listed seven things that a reliable deployment should include:

1. Retry logic for error handling
2. Thorough staging and testing
3. Load testing
4. Error handling and logging
5. A gradual rollout
6. Documentation and training
7. Monitoring and alerting

The judge model, Claude 3.5 Sonnet, found all seven in both the generated answer and the reference answer.